**`otlpContentCapture`**

`otlpContentCapture` is the device policy that turns on content capture for Claude Cowork's OpenTelemetry events on Team and Enterprise plans. An organization deploys it with its device management tool. In current versions of Claude Desktop, prompt text, Claude's responses, and tool inputs are off by default, and events carry only metadata unless this policy turns content capture on. After it is enabled, events should be routed through a collector that meets the organization's policies for logging that content.